**When to stop polling a dream**

A polling loop for a dream (an asynchronous Claude API job that reorganizes a memory store using past sessions) can end once the dream shows `completed`, `failed`, or `canceled`, because none of these values changes afterward. The loop is needed since the reply to the beta call `POST /v1/dreams` arrives before the work is done: it reports `pending` and lists nothing in `outputs`. The field that carries these lifecycle values, and the one to check on each poll, is `status`.